**Units for `timeout` in the Anthropic Ruby SDK: milliseconds or seconds? And where does it go?**

Seconds. Set it on the client to change the default for all requests, or inside `request_options` for a single request:

```ruby
# All requests: 20 seconds
anthropic = Anthropic::Client.new(timeout: 20)

# This request only: 5 seconds
anthropic.messages.create(
  max_tokens: 1024,
  messages: [{role: "user", content: "Hello, Claude"}],
  model: :"claude-opus-5-6",
  request_options: {timeout: 5}
)
```

Left unset, non-streaming requests time out after 10 minutes. Be careful if you also stream: a `timeout` set in either place ends any stream that runs longer than that value, so a client-wide `timeout: 20` stops a stream that passes 20 seconds.